Mention-driven triggers in Claude Code for GitLab CI/CD (currently in beta) start the Claude job when a comment contains `@claude`. Enabling them is an optional step of the manual setup. Add a project webhook for "Comments (notes)" that points to an event listener, if one is used. Then have the listener call the pipeline trigger API with variables like `AI_FLOW_INPUT` and `AI_FLOW_CONTEXT` whenever a comment includes the mention.